**Q: A colleague told me Claude Tag can be read-only on our warehouse in one channel and have write access in another. Is that really possible with the same service?**

Your colleague is right. Claude Tag's connectors are the tools and API keys that Claude uses for its work, and admins define them. Across an organization, different API keys can connect to the same service at different permission levels. Anthropic describes exactly this case: Claude might be given read-only warehouse access in a general channel and write access in the data team's private channel. What Claude may do with the warehouse therefore depends on the channel it is working in.